Four months after his fund bought an industrial cleaning business, an impatient managing director sees flat financials and proposes another round of cost cutting to show progress. The value-creation-plan skill in the private-equity plugin of Anthropic's anthropics/financial-services repository carries two notes that bear on this. The first is to be realistic about timing: according to the skill, "most PE value creation takes 12-24 months to show in financials", PE being private equity. Four months is well short of that range. The second concerns quick wins, the early moves such as pricing and obvious cost cuts. The skill says they matter for momentum and credibility, but warns: "don't over-rotate on cost cuts at the expense of growth". Both notes guide Claude when it drafts a post-acquisition plan with the skill.